**Ground rules for Zoom Meeting SDK signatures**

The Zoom plugin is a partner-built Claude plugin, kept in the GitHub repository anthropics/knowledge-work-plugins, that helps plan, build and debug Zoom integrations. Among the references in its meeting-sdk skill is the Meeting SDK Signature Playbook. The playbook opens with a diagnosis: most "join failed" issues in the Zoom Meeting SDK reduce to signature generation or to mismatched inputs. Its rules deal with those two areas.

The first rule concerns where the signature is made. Signatures are to be generated server-side only, and the SDK Secret is never to be shipped to the browser or the app.

Two further rules concern the inputs. The `meetingNumber` value must consist of digits only. The `role` value must match what the user is actually doing, and the playbook gives two values for it: `0` means joining as an attendee, and `1` means starting the meeting as host.

The playbook also separates Meeting SDK signatures from other Zoom credentials that a developer may confuse with them. OAuth tokens for the Zoom REST API are not Meeting SDK signatures, and tokens from the Zoom Marketplace JWT app type are not Meeting SDK signatures either. When a developer is mixing either kind of token into the work, the playbook instructs Claude to stop and clarify the difference.